A brewery supply marketplace is sketching database tables for agent access to its MCP server, and one table is meant to hold long-lived renewal tokens so that agents don't get cut off while reordering hops.

That table is unnecessary for Claude Managed Agents workload authorization grants (beta, available by request). A grant is a short-lived JWT that Anthropic signs and exchanges at the marketplace's token endpoint for an access token. Renewal works the same way: Anthropic signs a new grant. The authorization server therefore shouldn't issue a refresh token.

What the server does owe is the token's lifetime. It always includes `expires_in`, which lets Anthropic renew before the token runs out:

```json
{
  "access_token": "eyJhbGciOiJSUzI1NiIs...",
  "token_type": "Bearer",
  "expires_in": 300,
  "scope": "tickets:read"
}
```

The value 300 and the scope are examples; the response has no refresh token field.